A consulting firm closes out each client engagement by clearing its Slack channel from the firm's Claude setup. The developer automating this worries about shared material, since the same Bundle is attached to this channel and to several others still in use.

With the Claude Tag API (beta, Claude Enterprise organizations only), removing a channel deletes its stored settings and its Bundle attachments, meaning the links between the channel and its Bundles. The Bundles themselves and their contents are not deleted.

The larger risk is what the script can't see. Removal also deletes configuration that the API doesn't show, such as the channel's own lists of plugins, skills, and channel managers. An export built from API responses would miss those lists, so the developer adds a step to look at the channel in claude.ai before the delete request goes out.